After learning that printed output had broken her recipe-lookup integration for Claude for Desktop, Noor deleted all of its diagnostic messages. Now, when a lookup fails, she has no record of what happened and resorts to guessing.

She doesn't need to run without logs. Her integration is a STDIO-based (standard input/output) Model Context Protocol (MCP) server in TypeScript, and only one stream is off limits: standard output (stdout), where writes corrupt the JSON-RPC messages. Standard error (stderr) is safe, and `console.error()` writes there:

```javascript
// ❌ Bad (STDIO)
console.log("Server started");

// ✅ Good (STDIO)
console.error("Server started"); // stderr is safe
```

A logging library is the other option, provided that it writes to stderr or to files. Either choice gives Noor her diagnostics back while leaving stdout untouched.